Errors and Rate Limits are two separate reference pages for the Claude API. Errors, at `https://platform.claude.com/docs/en/api/errors.md`, lists the HTTP error codes, explains what each means and gives retry guidance. Rate Limits, at `https://platform.claude.com/docs/en/api/rate-limits.md`, holds the current limits, organized by tier and by model.